**The Haiku vote budget in math-olympiad**

On the Haiku tier, the math-olympiad skill (a competition-math plugin in anthropics/claude-plugins-official) sets a vote budget of 7 verifiers, agents that each vote to confirm or refute a proof. The outcome needs 5 confirms or 3 refutes. Voting uses the pigeonhole exit, which stops as soon as the result is decided. Haiku's refute threshold of 3 sits above Sonnet's 2 because the skill considers Haiku verifiers individually noisier; its file `model_tier_defaults.md` puts it as "don't let 2 confused Haikus kill a correct proof."